Midway through a long tutoring session, a chemistry homework app decides it wants a backup model in case the main one declines a question. The developer adds `fallbacks` to turn twelve only and receives a 400 error with the code `thread_fingerprint_mismatch`.

The session runs on a message thread, the beta feature (header `message-threads-2026-08-12`) that stores a conversation so later requests send only new messages. Server-side fallback, where another model can answer in place of the requested one, is available with threads on the Claude API. The choice has to be made at creation, though: `fallbacks` goes on every request of the thread or on none.

A continue request that adds the field, or drops it, gets that 400 error. Changing the value of `fallbacks` between requests is allowed. The fix for this app is to send `fallbacks` on the create request and on each continue request after it.